Two terminals on the same computer, each running Claude Code with the same mod loaded, see the same saved data. If the first saves a counter, the second can read that number and can also replace it. This happens because local sessions of a mod (a Claude Code plugin with hook code) do not get separate storage: they all use one `$.store`. Cloud sessions in an Anthropic-hosted environment behave differently, since Claude Code keeps their `$.store` on the VM of each session rather than on your machine.